**`prompt_verdict_timeout_ms` and `rollout_percentage`**

These two numeric fields sit in the `value` of the `inference_hooks_configuration` setting, which the Compliance API returns from GET `/v1/compliance/organizations/{organization_id}/settings`. Inference hooks inspect an organization's prompts by asking its endpoint for verdicts. `prompt_verdict_timeout_ms` gives the longest wait for a verdict on a prompt, expressed in milliseconds. `rollout_percentage` gives the share of requests that are inspected, as a number between 0 and 100.

In this illustrative excerpt, the wait is capped at 2,000 milliseconds and half of the requests are inspected:

```json
{
  "prompt_verdict_timeout_ms": 2000,
  "rollout_percentage": 50
}
```